**Q: Checking before I name a class in anthropic-sdk-python: base classes take "Base" as a prefix, not a suffix?**

Correct. The CLAUDE.md contributor guide in Anthropic's `anthropics/anthropic-sdk-python` repository names base classes `BaseX`, not `XBase`, as in `BaseClient` and `BaseAPIResponse`.

Three more class conventions sit alongside that one. An abstract member is declared with `@abstractmethod`, not with a body that raises `NotImplementedError`. A public class declares its attribute types above `__init__`, while an internal class can just assign them in `__init__`. Constructors of internal helpers that take several arguments are keyword-only, so that arguments can't be swapped by position.